**Editing files and scheduling work from the Claude tab**

Suppose a user of Claude Desktop on third-party platforms (3P) attaches a folder and wants Claude to write new files in it or modify existing ones, or wants Claude to set up a scheduled task. That work calls for a conversation with a larger set of tools than a chat offers. With Unified Claude, which gives chats and agentic work a shared **Claude** tab, such a conversation is called a task.